Claude 4.7 and later models, Claude Opus 5.6 among them, make up the high-resolution vision tier. A model in this tier handles an image natively up to 2,576 px on its long edge and up to 4,784 visual tokens, where one visual token is a 28×28-pixel patch. Support is automatic on these models: a request needs no beta header and the client has nothing to opt in to. All other Claude models stay on the standard tier, limited to 1,568 px and 1,568 visual tokens.